Users of a market research tool start a long report, close the app, and expect to pick up the chat the next morning. The developer saves the conversation only when the loop finishes without errors, so crashed sessions can't be resumed.

The tool uses async tools on the Claude Messages API, in which slow calls run in the background and deliver their results later. In Anthropic's async tool loop tutorial, a cleanup step closes the calls when the loop stops: it adds unsent final results to `messages` and marks stopped calls `failed`. That step makes no API request. Its results have an effect only if `messages` is saved and the conversation is sent again, and the tutorial program itself simply exits and discards them.

For resumable chats, save `messages` immediately after the cleanup has ended the calls. Do so even when the loop failed.